A plain `curl` request is enough to retrieve Medicaid policy for two groups of states covered by the anthropics/healthcare fraud-detection skill. Michigan and Wyoming each put out one large file in which a chapter is reached through a `#page=` anchor, which the skill's REFERENCE-DATA.md calls a monolithic single PDF. The larger group, roughly 30 states including Texas, Florida, Pennsylvania, Illinois, North Carolina, Virginia, Washington, Arizona and Massachusetts, splits its policy into per-chapter or per-service PDFs.